**Q: Our VP asked two analysts for the same metric and got two different numbers. We all use Claude Cowork. Can it help make us consistent?**

It can, if everyone shares one customized `/write-query` skill. That skill, from the Data plugin for Claude Cowork, reads the warehouse model, writes the SQL and answers the business question. Once you've customized it, it carries your team's warehouse model, your certified metrics and your answer format. Share that version with your teammates and every analyst writes SQL against the same definitions, so the business gets the same number regardless of which analyst they ask.